# Design note: where a session waits on self-hosted Claude Managed Agents with `postgres`

This note lists the places where work can wait on a self-hosted Claude Managed Agents server with `store.backend: postgres`, and the setting that controls each.

**Being picked up.** A server that has a free turn slot looks in the database for waiting work every `scheduler.claim_poll_interval`. The default is `1s`, the lowest allowed value is `50ms`, and the setting exists for `postgres` only.

**Finding a slot.** One server runs up to `scheduler.max_concurrent_turns` turns. Subagent turns have additional slots to themselves, a quarter of that number and no fewer than `4`. The default therefore gives 128 turns plus 32 subagent turns. Agents that belong to dynamic workflow runs fall under a separate limit of the same size as the setting.

**Getting a sandbox.** `scheduler.sandbox_claim` (`CMA_SCHEDULER__SANDBOX_CLAIM`) has two values. With `immediate`, the default, a worker can start the sandbox once the session is created, so the first tool call waits least. With `tool_call`, the start is deferred to the first tool call that needs the sandbox. Pick `immediate` when first-call delay matters most, and `tool_call` when many sessions never need a sandbox, since those then use none.

**Hearing from the model.** An attempt whose response delivers nothing for `limits.stream_idle_timeout` (`5m` by default) is given up. The call as a whole, retries included, is canceled at `limits.model_call_timeout` (`20m` by default).

**Hearing from an MCP tool.** The server gives up on one MCP tool call after `limits.mcp_call_timeout`, which defaults to `4m`. A deployment with tools that run longer needs a larger value.

These settings go in the server's YAML settings file, and a change needs a restart of the servers.